**Limiting Code to remote environments**

Making Claude Desktop's Code offer nothing but remote environments like SSH, with no sessions on the user's own device and none in WSL, became possible in third-party deployments with v4.23118.0, released 2026-11-05. The setting for it was `disableDesktopLocalSessions`. It was meant to be paired with `sshHostAllowlist`, which an administrator should configure at the same time.